**Support reply: "Your gateway gave me a 400 after I trimmed my chat history"**

Hello,

Thanks for the logs. You call Claude Haiku 5.5 through our Claude API gateway, and two separate things happened.

The first 400 came from the API's prefix check. Claude Haiku 5.5 has preserved thinking, so changes earlier in a conversation can invalidate the thinking after them. Your app cut the oldest turns and kept the recent ones along with their thinking. The messages which that thinking followed were no longer in the request, so it failed the check. You can fix this by removing the thinking from the kept turns or by sending `"drop_block"`.

You asked why we didn't absorb the error. A gateway shouldn't hide it. Whenever code in the middle rewrites a request, it changes a history that the caller may have no means to inspect or repair, so the prefix-check 400 has to reach the caller.

The second 400 was our fault. You tried `"drop_block"` and correctly sent `thinking.block_binding` together with this header:

```
anthropic-beta: thinking-binding-controls-2026-08-01
```

Our gateway accepts only fields and betas that it knows. It forwarded your setting but removed the beta header, and the API rejects that combination with a 400 error.

We have corrected the configuration. A gateway like ours needs two entries before customers can choose `"drop_block"`: the body field `thinking.block_binding`, and the beta `thinking-binding-controls-2026-08-01` as a permitted value in `anthropic-beta`. Both are now allowed, and both reach the API exactly as you send them. Please retry the trimmed conversation.